`model:` in `client.beta.agents.create` sets the model of a Claude Managed Agents agent (beta), and the Ruby SDK accepts a Symbol as its value. A name with hyphens needs Ruby's quoted Symbol syntax, which gives `:"claude-opus-5-6"`. The keyword sits in the same call as `name:`, `mcp_servers:` and `tools:`. Agents are persistent, so this call belongs in setup, with the returned agent ID stored for later sessions.

```ruby
agent = client.beta.agents.create(
  name: "GitHub Assistant",
  model: :"claude-opus-5-6",
  mcp_servers: [{type: "url", name: "github", url: "https://api.githubcopilot.com/mcp/"}],
  tools: [{type: "mcp_toolset", mcp_server_name: "github"}]
)
```